Fifty, 25, and 12.5 are the list-price multiples by which rewriting cached tokens exceeds reading them on different Claude models. The 50 applies to Claude Fable 5.1, Claude Fable 5.2, Claude Mythos 5.1, and Claude Mythos 5.2, whose reads cost 0.025x the input price. The 25 covers Claude Sonnet 5.5 and Claude Opus 5.5 at 0.05x, and the 12.5 covers Claude Haiku 5.5 at 0.1x. Each multiple divides that read rate into 1.25x input, the price of a write to the 5-minute prompt cache.